**Exercises: editing `messages` around async tool calls (Claude API)**

An async tool call gets a first running result and further `tool_result` blocks later. Claude can call a `wait` tool while results are pending.

**1.** Claude's response to job 12's first running result is empty and is left out. The job finishes. What does the call's block in the last `user` message become?

*Answer.* Only the outcome:

```json
{"type": "tool_result", "tool_use_id": "toolu_01", "content": "Job 12: 227 passed, 1 failed: test_login"}
```

Appending it to the "still running" text is accepted by the API, but Claude may then call `wait` and skip the report.

**2.** After another left-out response, the last `user` message contains the answer to a wait call, and a new result arrives. Is the answer deleted?

*Answer.* No. Other blocks remain as they are, and this one says how the wait ended.

**3.** A user closes the session during a backup. May the call stay `running`?

*Answer.* The API allows that indefinitely, but a resent conversation might leave Claude waiting for a result that never comes. Send the real outcome if possible, and otherwise write a `failed` result.

**4.** The backup's last result is a progress update that no response follows. Where does `failed` go?

*Answer.* It replaces the update and carries that update's output. Had a response followed, it would be added, and an unanswered `tool_use` block in the last response would be answered in the same message, with `A result arrived.` for a held wait call.

**5.** How is a replacement done on a message thread?

*Answer.* Earlier messages there are fixed, so edit your own copy and replay it in a new thread.